One law school clinic serves both tenants and asylum seekers, and it keeps a different first-meeting questionnaire for each group. The supervising professor wonders whether to upload one, both, or a merged version.

Both, according to the `cold-start-interview` skill, the one-time setup for the legal-clinic plugin in Anthropic's claude-for-legal repository. The skill treats the clinic's intake form as the supplier of practice-area-specific fields and makes it the backbone of `/client-intake`, the command that walks a student through intake on a new case. When a clinic has separate forms per practice area, such as immigration versus housing, Claude is instructed to take all of them.

In the same step, Part 4 of the interview, Claude asks for a scrubbed example case file if the professor has one. That file shows what a well-documented case looks like in this particular clinic.